**Content that reaches Claude without passing a label check**

If someone attaches a labeled file in a Claude chat, a project, or Cowork, or uses it as a local file in Cowork, its Microsoft Purview label isn't examined, because the file didn't come through the Microsoft 365 connector. Words lifted out of blocked content also escape: a passage pasted or typed from a blocked document, or a blocked email quoted inside a reply, forward, or draft that has no label. These routes lie outside sensitivity label blocking, which Enterprise plans have in beta.